**Can one middleware function serve both my sync scripts and my asyncio service in the Anthropic Python SDK?**

A synchronous middleware function can't be reused on the async client, because `AsyncAnthropic` accepts only async middleware. Middleware is the hook that runs your code before a request is sent and after the response arrives. To write a version for `AsyncAnthropic`, make three changes to the function you use with `Anthropic`:

1. Declare it with `async def` instead of `def`.
2. Forward the request with `await call_next(request)` instead of `call_next(request)`.
3. Use the `AsyncCallNext` and `AsyncAPIResponse` types where the synchronous function uses `CallNext` and `APIResponse`.

The layout stays the same: code before the awaited call runs on the way out, code after it runs on the way back, and the function returns the response or a replacement.